**Q: Turning on prompt caching for Claude Mythos 5. Is writing to the one-hour cache the same price as the five-minute one?**

The 1-hour write costs more. Prompt caching on Claude Mythos 5 has three prices, each per million tokens (MTok):

- 5-minute cache write: $12.50 / MTok
- 1-hour cache write: $20 / MTok
- Cache read: $1 / MTok

Both kinds of write cost more than the model's base input price of $10 / MTok, while a read is 10% of it. For a 100,000-token prompt, a 5-minute write is $1.25, a 1-hour write is $2, and each read is $0.10. The 10% read rate holds for Claude Mythos 5, but don't carry it over to every model: Claude Mythos 5.2, for example, reads at 2.5% of its base input price.